The all-tools-deferred error is a 400 response from the Claude API with the message "At least one tool must have defer_loading=false. All tools cannot be deferred." Deferred tools load into context only after Claude discovers them through tool search, and a request has to keep one or more tools outside that group. The cause is `defer_loading: true` on every tool, including the search tool. Removing the flag from the search tool fixes it:

```json
{
  "type": "tool_search_tool_regex_20251119",
  "name": "tool_search_tool_regex"
}
```